Width, overlay opacity, entry animation and corner radius are the settings to explore for a modal or dialog. For a card, they are shadow depth, radius, content layout and image, and for a button they are radius, padding, weight and the hover/active states. These three component-level ideas are among the example topics given in the design-playground template, which the playground skill of the Playground plugin (GitHub repository anthropics/claude-plugins-official) uses for interactive pages about visual design.